**Q: I'm building an orchestrator that fans out to dozens of small worker agents, and each must respond quickly. Which Claude model suits the workers?**

Consider Claude Haiku 5.5. It is built for high-volume, latency-sensitive work, and subagent tasks like your workers are among its typical uses. Classification, routing, and extraction are the other typical examples, so steps such as labeling an incoming item or pulling fields from a document fit it too.

Claude Haiku 5.5 also supports adaptive thinking, where the model determines when and how much to think. The optional `effort` parameter lets you trade quality against speed and cost. The model offers a 1M token context window and up to 128k output tokens.